**Choosing how long an advisor selection should last**

How long the choice should last determines how to select a model for Claude Code's deprecated advisor, the second model that Claude consults during a task. Trying one for a single session calls for the launch flag `--advisor`. A standing default kept in a settings file uses `advisorModel`. Changing the model in the middle of a session, and keeping that choice as the default, is the job of the `/advisor` command:

```
/advisor opus
```

None of these takes effect unless the session's main model supports the advisor.